**Habit adds a character that the flag doesn't need**

An architecture studio's developer has spent the morning writing `"@./prompt.txt"` in Anthropic CLI (`ant`) request bodies. Next comes a script that sends floor plans to the Claude API, and her fingers start typing the at sign again.

For this command it can be left off. The `@` prefix tells `ant` to replace a string with a file's contents, and it applies to stdin bodies and structured flag values, where a path would otherwise be ordinary text. Flags that natively take a file path already expect one, so they accept a bare path. `--file` on `ant files upload` is such a flag:

```sh
ant files upload --file ./ground-floor.pdf
```

The same PDF placed inline in a document block of `--message` on `ant messages create` does use the prefix: `data: "@./ground-floor.pdf"`.